Ravi's support team stores its approved prompt templates on a Model Context Protocol (MCP) server. His Python script contains pasted copies of those templates, which drift out of date whenever the team edits them. He wants to fetch the current one and send it straight to Claude.

The Anthropic Python SDK's `mcp_message` helper converts each message of an MCP prompt into the Anthropic API's type. It needs `pip install anthropic[mcp]` and Python 3.10+. Here `client` is an `AsyncAnthropic` client and `mcp_client` is an initialized MCP `ClientSession`:

```py
from anthropic.lib.tools.mcp import mcp_message

prompt = await mcp_client.get_prompt(name="my-prompt")
response = await client.beta.messages.create(
    model="claude-sonnet-5-6",
    max_tokens=1024,
    messages=[mcp_message(m) for m in prompt.messages],
)
```

He fetches the prompt by name, maps `mcp_message` over `prompt.messages`, and passes the list as `messages`. The Claude API's `mcp_servers` parameter wouldn't fit, as it is meant for remote servers when only tools are needed.